Anyone looking for a finished rule that blocks dangerous rm commands can read `dangerous-rm.local.md`. For a warning about console.log there is `console-log-warning.local.md`, and a warning about editing .env files is in `sensitive-files-warning.local.md`. Of the three, the first blocks while the other two warn. All are complete example rules stored in `${CLAUDE_PLUGIN_ROOT}/examples/` and shipped with hookify, a plugin in the anthropics/claude-plugins-official repository.